**An AI-specific standard among Anthropic's credentials**

*Question:* My understanding is that Anthropic's credentials for the Anthropic API are only general security ones and that nothing on the list is specifically about AI. Am I right?

*Answer:* No, one of them is about AI. Anthropic maintains ISO/IEC 42001:2023, which covers AI Management Systems, for its commercial products such as Claude for Work and the Anthropic API. It is a separate credential from ISO 27001:2022, which Anthropic also maintains for those products and which covers Information Security Management.

When you write it down, the full identifier is ISO/IEC 42001:2023. It appears on the list for commercial products; consumer products such as Claude Free, Pro and Max are treated separately. Anthropic's Trust Portal has more information.